Several Claude Code paths cost little or nothing to clear. Nothing user-facing goes missing when you remove the `debug/`, `plans/`, or `shell-snapshots/` directory under `~/.claude/`. The cached copy of an organization's server-managed settings is fetched again at the next start, after you delete `~/.claude/remote-settings.json`. Two other caches are refreshed without any action from you, so removing them loses nothing: `~/.claude/policy-limits.json`, refreshed automatically, and `~/.claude/cache/changelog.md`, refreshed in the background.